**Working across two codebases**

Kenji maintains the same SDK in two languages and ports every merged change by hand. He wants the port automated and wonders whether one job can see both codebases, and where its edits will land.

A Claude Code cloud scheduled task, currently in research preview, works in one or more GitHub repositories. In the **New scheduled task** dialog, Kenji selects both in the **Repository** row below **Trigger**. If that row isn't there, he expands **Advanced settings** and finds **Repository** on the **General** tab.

At the start of a run, each selected repository is cloned into the cloud session. Claude then creates branches prefixed with `claude/` for its changes, so Kenji looks for that prefix when he wants to find the ported code.